A game-modding tool has Claude write long quest scripts and hand them to a save function. The connection is streamed, yet the progress bar freezes for minutes on large scripts. The developer has been blaming a proxy and raising timeouts.

The pause is the Claude API's default behavior. Tool input reaches a streaming client in `input_json_delta` events, and the API buffers and validates each parameter before emitting any of those events for it. With something as small as `{"location": "Paris"}` the wait cannot be seen. A file body, code block or document is different: nothing arrives until the entire parameter is generated, and 20K tokens means a silent gap of several minutes.

Adding `eager_input_streaming: true` to the user-defined tool switches the buffering off for that tool. Validation goes with it, so the client has to cope with invalid JSON.